**I deleted the Claude iOS app, so my paid plan is canceled, right?**

*I uninstalled Claude from my iPhone yesterday because I don't need the paid plan anymore. That takes care of it, doesn't it?*

No, it doesn't. Uninstalling Claude for iOS removes the app from your device, but an active paid Claude subscription is not canceled automatically when the app is deleted. You need to cancel it as a separate step. The Claude Help Center article "How do I cancel my paid Claude subscription?" has the instructions, at https://support.claude.com/en/articles/8325617-how-do-i-cancel-my-paid-claude-subscription. Follow those to end the subscription.